**Writing our incident runbook. For the token types on a Claude Enterprise MCP tunnel I put "find token, three-dot menu, Revoke". Does that line also cover the Beta token on our research preview tunnel?**

It doesn't. That line works for setup tokens and connect tokens, but a **Beta token** has no **Revoke** option. Give it a separate entry with two actions, both done by an Owner (the Owner or Primary Owner role):

- Rotate the Beta token. The tunnel's page opens from **Organization settings > Tunnels** in claude.ai.
- Contact your Anthropic account team.

Add a warning beside the first action: rotation disconnects the tunnel clients that use the token. The trigger for the entry is that the Beta token could be exposed, so a suspected copy is enough to start.